Repeated SessionStart hook failures in a Claude Code self-hosted environment (public beta, Team and Enterprise plans) are visible in a counter exposed by the runner, the process that executes cloud sessions on your hosts. More than three failures per namespace within 10 minutes match this Prometheus expression:

```
sum by (namespace) (increase(claude_code_self_hosted_runner_session_start_hook_errors_total[10m])) > 3
```

The sample rules attach `for: 5m` and severity `warning` to it under the name `ClaudeRunnerSessionStartHookErrors`. Change the limit of 3 if your fleet size or SLOs call for another number.